**`unauthorized_client` on a Linked billing token refresh**

`unauthorized_client` is what `auth.claude.com` returns for every refresh of a working customer token once the app's operator service account has been changed or archived. The operator is the one service account allowed to bill the app's linked customers in Linked billing, a Claude Platform OAuth beta feature. Tokens that were already revoked or have expired behave differently. After a change, they get `invalid_grant`. After an archive, they can get either `invalid_grant` or `unauthorized_client`.